Two dates frame the lifecycle of Claude Opus 5.5 (`claude-opus-5-5`), a legacy model from Anthropic. Its release took place on September 22, 2026. Its retirement is listed as "not sooner than September 22, 2027", one year after the release. That wording sets a lower bound and does not name a fixed shutdown day, so the actual retirement could come later.